A Claude project is a self-contained workspace in the Claude apps with its own knowledge base of uploaded documents. Keeping related files in the same project helps Claude draw connections between them. In a research support project, for example, competitive reviews, user research data and customer feedback sit side by side, and Claude can help synthesize those sources.